**Connect storage in the Claude Console, for a customer's bucket**

**Connect storage** is the Claude Console flow that connects a bucket for Enterprise Frontier Safeguards (EFS) on Claude Platform. It sits under **Storage destinations** on the Data retention page, with **Organization** selected at the top. A customer's bucket needs two additions. First, select **Use this storage destination exclusively for one of your customers** and choose their user profile. Second, at the **Create in AWS** or **Create in Google Cloud** step, give the customer what the step shows.